Bundle attachment is the second step of turning Claude on in an approved Slack channel with the Claude Tag API (beta, Claude Enterprise organizations only). A Bundle is a named set of access. Once the channel is set up with `enabled` (`Enabled` in C# and Go) set to `true`, attach each Bundle that the channel needs right away. The timing ensures that Claude's first session in the channel has its tools.